**We want to script group creation for our company's Claude setup. What's the endpoint?**

Send a `POST` request to `/v1/organizations/rbac_groups`. This is the Create RBAC Group endpoint of the Claude API, part of the beta organization endpoints, and it adds a new RBAC Group to your Claude Enterprise tenant. The full URL is:

```
POST https://api.anthropic.com/v1/organizations/rbac_groups
```

Check your organization type before you write the script, because the endpoint works for Claude Enterprise organizations only. The request body carries the group's `name`, for example `{"name": "Engineering"}`, and a successful call returns the newly created group as a `BetaRBACGroup` object.